**Matching the environment behind the Claude Cookbook RAG guide**

Someone who wants the same data and plotting libraries as the recorded run of Anthropic's retrieval example would start from Python 3.11. On top of it, the run had scikit-learn at 1.5.1, seaborn at 0.12.2 and matplotlib at 3.7.2, along with numpy 1.24.4 and pandas 2.0.3. Those five packages handled data manipulation and visualization when the setup was recorded for the Claude Cookbook guide "Retrieval augmented generation" (RAG), which was published on July 2, 2024.